**Q: The prompt fix from my Claude app's eval loop is going into a PR. The eval files are still uncommitted. Keep them or toss them?**

Commit the eval. After an eval hill-climb (improving a Claude-powered app over rounds against a fixed eval), there are three ways to handle an uncommitted eval and flow directory:

1. Commit the eval.
2. Commit the eval plus transcripts.
3. Don't commit.

Get fresh file and size counts before choosing, since there are now multiple rounds of output. The recommendation to commit rests on future use. The change in your PR is only half the value of the work. The other half is being able to re-baseline on the next model, meaning measure a new starting score, without rebuilding the eval.